Choosing a model to give strategic guidance to another Claude model starts with two comparisons. Is the candidate at least as capable as the executor, the model doing the task? Is it at least as capable as Claude Sonnet 4.6? In general, both answers must be yes for the candidate to serve as the advisor in the beta advisor tool (`advisor_20260301`). The final word on validity is the set of supported advisors defined separately for every executor model.